**Platform notes for Claude Desktop and the Claude Code CLI**

Several capabilities of Claude Code depend on the operating system and on whether it runs in the Claude Desktop app's Code tab or in the terminal CLI.

**macOS.** Computer use, which lets Claude open apps and control the screen, is available both ways. Desktop provides app and screen control, and the CLI turns it on via `/mcp`. The CLI drives the iOS simulator through computer use, while Desktop automatically opens an iOS Simulator pane. The app version appears under **Claude** in the menu bar, then **About Claude**.

**Windows.** Desktop offers app and screen control here too. To read the app version, click **Help**, then **About Claude**. On Windows and on macOS, a click on the version number copies it to the clipboard.

**Linux (beta).** The desktop app for Linux doesn't have Computer Use yet.

**macOS and WSL.** MCP servers defined for the desktop app in `claude_desktop_config.json` aren't loaded by the standalone CLI. On these two platforms, the following command brings them over by copying them into `~/.claude.json`:

```bash
claude mcp add-from-claude-desktop
```

**Version-dependent setting.** Starting with Claude Desktop v4.29.0, users who want new versions sooner can set **Release channel** to **Latest** in place of **Stable**. The control is under **Settings > This computer > System**. When the menu doesn't list **This computer**, it's under **Settings > Desktop app**.